**Quick one: the Sonnet and Haiku rows in Anthropic's defect-search results say "default effort." Which level is that, and was thinking on?**

The level differs by model. In that benchmark, Claude Sonnet 5.5's default effort was `high` and Claude Haiku 5.5's was `medium`. Effort is the setting that trades cost for intelligence, so the two rows were measured at different levels, whether the model worked alone or served as a subagent. Thinking was left at the Claude Managed Agents platform default, which is on, with the model choosing when to think. Compare your own runs against those rows with that in mind: Claude Haiku 5.5's solo result came from `medium`, and Claude Sonnet 5.5's came from `high`.